Someone reading up on Claude Sonnet 5.6 and someone reading up on Claude Opus 5.6 end up at the same document, because Anthropic covers the two models together. The address carries both model names: https://www.anthropic.com/document/claude-opus-5-6-sonnet-5-6-system-card. This shared piece of detailed model documentation is titled the Claude Opus 5.6 and Sonnet 5.6 System Card.